`results.jsonl` holds the raw JSON from an eval built with the claude-api skill's build-eval workflow, and it counts as an implementation detail. The file to hand over is `.claude/hillclimb/<flow>/report.html`. That report carries the per-case detail, and each of its rows links to the transcript for that case. It is normally delivered as a file path plus a one-line headline stating the baseline score and the number of cases.